**Q: Of the four ways to manage tool context on Claude Platform, which ones actually free up room in the window?**

Three of them do. Tool search holds tool definitions back until Claude asks for them. Programmatic tool calling runs a chain of calls as one script in Anthropic's code execution sandbox, so the intermediate results never reach the conversation history. Context editing removes old `tool_result` blocks that are already there.

Prompt caching is the odd one out. It lowers what you pay for repeated tokens on subsequent requests, but the number of tokens in context stays the same. If your agent is running out of space, choose among the first three. If the trouble is the bill for a stable tool list, caching is the match.